A team that already tuned its token spending for Claude Opus 4.7 can apply the same advice to Claude Opus 4.8, because the guidance carries over. An agent or a coding task opens at `xhigh`. Other jobs where intelligence matters mostly run at `high`. Dropping to `medium` or `low` waits until an eval run has shown that results stay good there. The Messages API control for all of this is effort, sent as `output_config.effort`.